`AADSTS500011` appears in the logs of a brewery's label-copy generator the first time it asks Microsoft's directory for a token to use with Claude. A teammate testing from a virtual machine sees `AADSTS50001`. Both messages say "resource not found in tenant".

The two codes point to one cause in Workload Identity Federation with Microsoft Entra ID: the audience for the Claude API has not been registered. `AADSTS50001` comes from the managed identity endpoints and `AADSTS500011` from the Entra token endpoint. Entra issues a token only when the requested audience exists in the tenant as an app registration with a service principal, so no token request succeeds until both exist.

```bash
APP_ID=$(az ad app create --display-name claude-api-federation --query appId -o tsv)

az ad app update --id "$APP_ID" \
  --identifier-uris "api://$APP_ID" \
  --set api.requestedAccessTokenVersion=2

az ad sp create --id "$APP_ID"
```

After these commands run, every workload in the tenant can request tokens for that audience.